`models.list` grants access to `GET /v1/models` on Claude Models on Google Cloud (Anthropic managed), and its companion `models.get` grants access to `GET /v1/models/{model_id}`. Both are read-only IAM permissions. No predefined role is without them: `roles/claude.admin` (Claude Admin), `roles/claude.user` (Claude User) and `roles/claude.viewer` (Claude Viewer) each contain the pair.